**PostgreSQL as the Claude apps gateway's state store**

PostgreSQL is the database in which the Claude apps gateway, the service that Claude Code users in an organization sign in to, stores its state. Either a self-hosted server or a managed service works, provided it runs PostgreSQL itself at the gateway's minimum version or later. A product that merely implements the Postgres protocol does not qualify. Distributed SQL databases fall into that group, and the gateway doesn't support them.